Tracing a Claude Code session back to the machine it ran on is possible from v2.1.326 onward, through one variable in your OpenTelemetry setup. Three places count: the `env` block of managed settings, the `env` block of user settings, and the shell that launches `claude`. A value placed only in project or local settings is ignored, which you can confirm with `/status` in a terminal session. The variable is `OTEL_RESOURCE_INCLUDE_HOST`, set to `1`:

```bash
export OTEL_RESOURCE_INCLUDE_HOST=1
claude
```